**Rotate first, patch later? Our own workers on self-hosted Claude Managed Agents run the `srt` script, and one has the server API key in its environment.**

Reverse that order: close each leak, and only then issue new keys.

For the worker with the server API key in an environment variable, agents are able to read it. Take it out of the worker first. Next, replace it using the same procedure as for the sample server API key, and replace your environment keys too.

With the `srt` sandboxing script, sandbox code could read the environment key. Set up the script and its policy again from the documentation in the new release's archive, and replace the environment key afterward. Both fixes can happen before you upgrade.